Whether Tres Finance accepted a request to collect on-chain data is answered by a single Boolean, `status`. It reads `false` if the trigger failed and `true` if the job, called a commit, was accepted and placed in the queue. Alongside it come `message`, a brief readable string like `"Commit triggered"`, and `commitId`, the UUID by which the user can refer to this run afterwards.

```graphql
{
  status
  message
  commitId
}
```

These are the return fields of `triggerCommit`, the GraphQL mutation run by the `tres-data-collection-commit` skill of the TRES Finance plugin for Claude Code.